Closed captions, sign language, interpretation, webinar Q&A and live streaming are Windows-only features of the Zoom Meeting SDK, according to the Zoom plugin in the knowledge-work-plugins repository from Anthropic. An app reaches captions with `GetMeetingClosedCaptionController()` and sign language with `GetMeetingSignInterpretationController()`. Interpretation is behind `GetMeetingInterpretationController()`, Q&A for webinars is behind `GetMeetingQAController()`, and streaming is behind `GetMeetingLiveStreamController()`. The object that offers all five getters is `IMeetingService`.